**Reading a smart report for waste**

Amara leads customer operations at a travel company on Claude Enterprise and suspects some of her team's spending goes nowhere. She generates a smart report, in which Claude reviews a sample of transcripts and breaks down spend at list price, and reads these sections:

- **Cost per session by type of output** shows which kinds of work are expensive to produce, so she can compare cost with value.
- **Most common frictions** and **Inefficiencies** expose rework loops and sessions with no usable output. Repeated friction often points to a connector or setting that can be turned on in minutes.
- **Recommendations** lists recurring workflows to package as shared skills; after rollout, she tracks their cost and ROI in the Skills view of Analytics.
- **Most expensive sessions** shows where spend concentrates.

She uses the findings to plan investment, since smart reports aren't designed to evaluate individuals.